An agency developer, Arjun, has one enormous prompt that asks Claude to sort an incoming brief, draft copy, check it and translate it. He cannot decide whether to split the job into fixed steps or let Claude choose its own actions. His project runs on Vertex AI.

That design question belongs to "Agents and workflows", the last topic module of the Claude Academy course "Claude with Google Cloud's Vertex AI". Three lessons cover workflow patterns: parallelization workflows, chaining workflows and routing workflows. Two more cover agents and tools, and environment inspection. The closing lesson is "Workflows vs agents", which addresses the comparison Arjun is stuck on.

He could read the routing lesson with his sorting step in mind and the chaining lesson for drafting and checking, then take the module's quiz.